A wine shop's pairing assistant uses the Claude Messages API. Its developer scripts a series of trials, stepping through several models and effort levels against a scored test set. The script verifies once, at startup, that the long cellar list is being reused between calls, then records cost for each trial.

A single startup check is not enough, because of two scoping facts about prompt caching. First, the cache is per-model. Second, on the Messages API the top-level effort shapes the rendered prompt. Either kind of decision can therefore break a cache that was healthy a moment earlier, and the extra cost looks like model behavior.

The script should re-verify cache health after every step of this model × effort walk: breakpoints set, no dynamic content in the cached prefix, and `cache_read_input_tokens` nonzero in responses. The same check follows every later model or effort decision.